# Decision guide: filling in an action instance

Under the Actions Specification (v2) of the Claude Agent SDK email-agent demo, an agent offers a one-click operation in chat by creating an action instance from a template, which is a user-specific pattern with a parameter schema. The example instance has eight fields: `instanceId`, `templateId`, `label`, `description`, `params`, `style`, `sessionId` and `createdAt`. Three of them take computed values in the TypeScript example: `"act_" + generateId()` for `instanceId`, `currentSessionId` for `sessionId` and `new Date().toISOString()` for `createdAt`. The other five involve a choice.

**Which `templateId`?** Pick the template that matches the specific operation. Templates are tailored to the user's own workflows, vendors, teams and processes, so a payment reminder to ACME Corp uses `send_payment_reminder_acme`, and a generic `send_email` is the pattern to avoid.

**How detailed a `label`?** Make it highly specific. "Send email" is too vague, while "Send payment reminder to ACME Corp for Invoice #2024-001 (15 days overdue, $5,000)" names the company, the invoice, the delay and the amount.

**What goes in `description`?** Give full details of what the action does. The example instance uses "Invoice #2024-001 ($5,000) is 15 days past due".

**Which `params`?** Supply all that the template's schema requires. The reminder example passes `invoiceNumber`, `amount`, `dueDate` and `daysPastDue`.

**Which `style`?** Three values exist:

| If the action is | Use |
|---|---|
| A main recommended action | `primary` |
| Optional or an alternative | `secondary` |
| Destructive or risky, such as delete or bulk archive | `danger` |

The payment reminder is the recommended response to the overdue invoice, so the example gives it `primary`.